**An empty `partial_json`, then half a city name**

*Raw SSE from the Claude Messages API. First tool delta is `""`, and a later one is ` Francisc`. Broken stream?*

Nothing is broken. A `tool_use` block's arguments travel in `content_block_delta` events whose delta type is `input_json_delta`, and each `partial_json` field is only a string fragment. An example `get_weather` call opens with an empty fragment, followed by `{"location":`, ` "San`, ` Francisc`, `o,` and ` CA"}`. The cuts land in the middle of a value:

```sse
event: content_block_delta
data: {"type":"content_block_delta","index":1,"delta":{"type":"input_json_delta","partial_json":" Francisc"}}
```

Only the concatenation, `{"location": "San Francisco, CA"}`, is complete JSON. One approach is to accumulate the strings and parse them on `content_block_stop`; partial JSON parsing or the SDK's streaming helpers are the alternatives.